"Third way engineering" is Aaron Dignan's name for the design philosophy behind Rowan, Rocket Money's Claude-based financial agent. Dignan, the company's VP of Product & AI, believes most people are either "all in" on agents or stuck in a fully programmatic approach, and that neither is right. He imagines superintelligence arriving tomorrow: it would almost certainly write code to automate canceling subscriptions rather than treat each cancellation as a novel agentic problem. "Let's behave as if that intelligence is already here," he said, "and build accordingly."